Signing in to Claude Code in the terminal with a personal Claude account has two effects: the organization sign-in ends, and the locally stored copy of the Enterprise Admin Console settings is removed. Even where the computer requires the organization sign-in, a claude.ai login can start sessions on the Anthropic API that run without those settings. Of the two managed settings keys that name an organization, `allowedAdminConsoleOrgUUIDs` has no hold on this case; the one that limits it is `forceLoginOrgUUID`.